# Where each part of the commerce-agents shopping agent lives on Managed Agents

Anthropic's commerce-agents GitHub repository includes a shopping agent that a business embeds in its app for customers. The directory `shopping-agent/managed-agents` deploys it as an Anthropic-hosted agent on the Managed Agents API, which is in beta.

The platform runs the agent loop and holds the session. The repository supplies the skills, the prompt and the tool contracts. The business keeps its commerce data behind a Model Context Protocol (MCP) server that it hosts, and the agent sees what that server returns on each call and nothing else.

Two connections join these parts. On one side, the business's app sends `user.message` events to the hosted agent and receives `agent.message` and `agent.custom_tool_use` events in return. On the other, the hosted agent calls the storefront-mcp-server using MCP over HTTPS, with a credential taken from a vault. That server runs on the business's own infrastructure over a `StorefrontBackend`.

The hosted agent is described by a manifest, `shopping-agent/agent.yaml` inside that directory. It sets the model and effort and declares 5 skills, 13 storefront tools and 7 presentation tools. Beside it is the system prompt, `system.md`, derived from `shopping_agent.prompt.build_static_system`, with a header that lists what differs.

The repository's `storefront-mcp-server/` is only a reference implementation and is the part a deployment replaces. It serves 127.0.0.1:8200/mcp and is reached through an HTTPS tunnel or the business's gateway. The identity section of the server's README describes the change that a production deployment makes.